**McpOauthValidate in Claude Managed Agents**

McpOauthValidate validates an MCP OAuth credential in Claude Managed Agents (beta). Such a credential is a secret stored in a vault, the credential store that Anthropic manages for the developer. OAuth with auto-refresh is one of two kinds of MCP credential that vaults hold, the other being static bearer tokens. The operation is a `POST` to a suffix on the credential's path.

```
POST /v1/vaults/{vault_id}/credentials/{credential_id}/mcp_oauth_validate
```